Hana's TypeScript worker starts many new Claude Agent SDK sessions a day, all mirrored to an external `SessionStore`. The transcripts also pile up in the machine's usual config directory, and she has been clearing them with a cron job.

A fresh session with a store still writes locally. To keep it from leaving a transcript on local disk, she sets `CLAUDE_CONFIG_DIR` in `options.env` to a new, private temp directory:

```typescript
options: {
  sessionStore: store,
  env: { ...process.env, CLAUDE_CONFIG_DIR: tempDir }, // tempDir: new, private temp directory
}
```

Spreading `process.env` matters in TypeScript, because the `env` option replaces the subprocess environment. Runs resumed from the store need none of this, as they delete their local copy already. One caution applies: with a temp config directory, a claude.ai login or an `apiKeyHelper` in the user `settings.json` fails with `Not logged in` until she supplies a token, an API key, or copied config files.